**One session, several pull requests**

When a single Claude Code background session works on multiple pull requests, its row in agent view doesn't show each number. The color at the row's right edge follows whichever open pull request most needs attention, and the full set is listed in the peek panel, the detail view that `Space` opens on a selected row. The text in the row itself becomes a count, for example `3 PRs`. Agent view, started with `claude agents`, is in research preview.